Version 11.0.0 of the Anthropic C# SDK (2025-12-01) and version 12.0.0 (2025-12-10) each listed one breaking change, and it was the same in both: the client's properties switched to readonly types. A breaking change is one that can require existing code to be updated. The two releases also shared a performance improvement, which was the use of asynchronous deserialization in the `HttpResponse` type.